**Reference: tool names in the VideoDB connector for Claude**

VideoDB is a Claude marketplace connector for watching, searching and editing videos with Claude. Its listing names 24 tools, arranged here in groups by what their names refer to.

| Group | Tools |
|---|---|
| Questions | `ask_video`, `ask_collection` |
| Clips | `generate_clip`, `compile_clips`, `create_highlight_clip` |
| Subtitles and thumbnails | `add_subtitles`, `generate_thumbnail` |
| Downloads | `download_stream`, `download_timeline_render` |
| Streams and events | `connect_rtstream`, `create_rtstream_index`, `create_rtstream_alert`, `create_event`, `export_rtstream_recording` |
| Collections and indexes | `create_collection`, `create_index`, `aggregate_index` |
| Deletion | `delete_audio`, `delete_collection`, `delete_image`, `delete_index`, `delete_scene_index`, `delete_understanding`, `delete_video` |

Deletion is the largest of these groups, with seven tools. Three of them name a kind of media (`delete_video`, `delete_audio`, `delete_image`), two name indexes (`delete_index`, `delete_scene_index`), and the remaining two are `delete_collection` and `delete_understanding`.

The two question tools differ in the object that they name: `ask_video` refers to a video and `ask_collection` to a collection. Three tools have "clip" in their names, namely `generate_clip`, `compile_clips` and `create_highlight_clip`.

The word "index" appears in five tool names across three groups: `create_index`, `aggregate_index`, `create_rtstream_index`, `delete_index` and `delete_scene_index`. The prefix "create" begins six names: `create_collection`, `create_event`, `create_highlight_clip`, `create_index`, `create_rtstream_alert` and `create_rtstream_index`.